**Reading sandbox, egress or model request details on 0.20.0**

Tools that look up a session's sandbox or egress, an environment's sandbox options, or an admin model request need an extra beta on self-hosted Claude Managed Agents 0.20.0. The affected routes under `/cma-server/` are `sessions/{id}/sandbox`, `sessions/{id}/egress`, `environments/{id}/sandbox_options` and `admin/model_requests/{message_id}`, and they answer `400` when it's missing. Anyone running 0.17.0 or earlier waits until the upgrade is done to make the change. On those requests alone, never as a client default, include `self-hosted-2026-12-01` in `anthropic-beta`.